Retrying is a natural reaction when a Code session in Claude Desktop on 3P fails, but a second message gets the same result when the trouble is an unaccepted Claude Code version. As long as the organization's corporate launcher (the program that starts Claude Code for it) runs that version, each new message returns the identical card. This is true of `Your organization's launcher didn't start Claude Code` and also of `Your organization's launcher started a different Claude Code version`.